**Does it matter what I use to copy a Managed Agents session's `/workspace`? I'd normally grab whichever recursive copy tool is handy.**

It does matter. When you copy files from the `/workspace` of a self-hosted Claude Managed Agents session, choose a tool that doesn't follow symbolic links. `tar` is one such tool. A symbolic link is a file that points to another path, and a tool that follows it copies the link's target in place of the link. The advice applies to both ways of reaching the files: copying from the running container or pod, and mounting the volume read-only. Before using your usual tool, check how it treats links, or just use `tar`. Afterward, unpack the archive in an empty folder.